**Why a relayed prompt says only "Run shell command"**

A remote approver on a Claude Code channel may see nothing more than `Run shell command`, with no hint of what will execute. That fixed text appears when the model supplied no summary for a Bash call. Even when a summary exists, it is prose about the call and not the command line. The actual command is in `input_preview`, so a channel server (an MCP server, in research preview) should display that too if space allows. The summary field behaving this way is `description` in the permission request's `params`.